`memory_store` is the only resource type accepted by self-hosted environments in Claude Managed Agents. It attaches a memory store, a public beta collection of text documents that persists across sessions. Self-hosted sessions declare it just as cloud sessions do, in `resources[]` at creation, as in this Python SDK call. Self-hosted environments on Claude Platform on AWS or Claude Models on Google Cloud (Anthropic managed) do not offer memory stores.

```python
session = client.beta.sessions.create(
    agent=agent.id,
    environment_id=environment.id,
    resources=[{"type": "memory_store", "memory_store_id": store.id}],
)
```